Someone looking for free skills to audit, fix or build work in Google Ads, Meta Ads, LinkedIn, GA4 or Tag Manager with Claude can find a plugin for that purpose in the Claude marketplace. PaidSync.ai is the company behind it, and the plugin is called Google Ads and Meta Ads Skills. The marketplace page sits at claude.com/marketplace/plugins/paidsync-ads-skills and describes the skills as free.